**We have a couple of Slack channels full of alerts and backlog items that nobody ever gets around to. Is that something Claude Tag is meant for?**

Anthropic names that situation as a use for Claude Tag, its product for adding @Claude to Slack. The company says @Claude can manage work in the channels a team never had bandwidth for. Its examples are monitoring backlogs, triaging alerts and surfacing what needs a human to review. The stated aim is that work which keeps getting pushed out can finally be completed. In an alert channel, that would mean Claude triages the alerts and brings forward the ones a person should look at.